Ferry passengers crowd the terminal's help screen just before each sailing, then nobody touches it for forty minutes. The developer loads the long timetable prompt once at power-on, yet the first answer after every lull is slow again.

That power-on call is a Claude API prompt cache pre-warm: a `max_tokens: 0` request that writes the cache and generates nothing. The entry it writes has the same time to live (TTL) as any other, so it expires during the lull. Two fixes exist for gaps longer than the TTL. Repeat the pre-warm at least every 5 minutes on the default cache, or use the 1-hour TTL (`ttl: "1h"`) and re-warm less often. Each pre-warm that writes the cache carries the normal cache-write charge. Real requests arriving more often than every 5 minutes keep the cache warm without a timer.

```python
# Python SDK; repeat just under the TTL during quiet periods
client.messages.create(
    model="claude-opus-5-6",
    max_tokens=0,
    thinking={"type": "adaptive"},     # example: copy real traffic's values
    output_config={"effort": "high"},
    system=[{
        "type": "text",
        "text": TIMETABLE_PROMPT,
        "cache_control": {"type": "ephemeral"},
    }],
    messages=[{"role": "user", "content": "warmup"}],
)
```